**Q: I assumed the self-hosted `ant` worker would create `/workspace` and put everything there. Where do skills and tool files really end up?**

They go to the working directory, which you choose with `--workdir`. For the `ant` CLI worker in self-hosted Claude Managed Agents (beta), this is the directory where skills are downloaded and where tools read and write files.

The default is `.`, meaning the current directory at launch, and not `/workspace`. The directory also has to exist before the worker starts, so create it first:

```bash
mkdir -p "$HOME/workspace"
ant beta:worker poll --workdir "$HOME/workspace"
```

Leave the flag out and the files land in whichever directory you started the command from.